`superclock-alarms` is a skill in the Superclock plugin for Claude. According to its marketplace description, it covers setting, changing and removing real alarms on the person's iPhone with Superclock. It also covers starting and stopping timers, setting limits on time in apps, seeing and undoing changes, and sending feedback. It is one of three skills that the plugin includes.